A search box in a car-rental company's internal tool finder suddenly matched nothing. The finder indexes the company's Claude Enterprise plugins by title and summary, and last night's refresh stored blanks for every entry. The developer suspects that the plugin authors cleared their descriptions.

The breadth of the pattern points elsewhere. The company uses a customer-managed encryption key, which encrypts five plugin version fields: `display_name`, `description`, `manifest_version`, `release_notes`, and `components`. While that key is unavailable, Plugins API reads and lists such as `GET /v1/organizations/plugins` normally still succeed, but those five fields come back as `null`, possibly on every plugin and version in the response.

A `null` there does not show that nothing was declared. When all five fields are `null` across the whole response, the indexer should suspect the key, keep its previous values, and read again after the key is restored.